In Sofia's terminal, `uv run weather.py` starts her Python tool server without trouble. She added it to Claude's desktop app with `"command": "uv"` and a correct folder path, restarted, and the server still does not come up.

One thing to check in Claude for Desktop is the `command` field. For a Model Context Protocol (MCP) server listed under `mcpServers` in `claude_desktop_config.json`, that field may need the full path to the `uv` executable instead of the bare name. The command that prints it depends on the platform:

```bash
# macOS/Linux
which uv
```

```powershell
# Windows
where.exe uv
```

Sofia copies the printed path and puts it in place of `uv` in this part of her entry:

```json
"command": "uv"
```

A Windows path inside JSON uses double backslashes (`\\`) or forward slashes (`/`). She then saves the file and restarts Claude for Desktop.